Troubleshooting trees keyed to fault codes, tolerances and specified procedures are already on hand in a PDF in the document library, yet nobody opens that PDF while a machine is down. This is how the evidence-sources reference of the breakdown-diagnosis skill, part of Anthropic's Claude for Manufacturing plugin, characterizes the manufacturer's manual. Of the five kinds of evidence the skill draws on, which the reference ranks by value, the manual takes fifth place.